**Where to ask, and where the answer appears**

To have Claude check dashboards or investigate an alert, go to the Slack channel where the alerts arrive and paste a message there that mentions `@Claude`. Both the progress and the final findings are posted in that message's thread. Such a message is a Claude Tag monitor-watch prompt. It relies on the dashboards connected to the channel through a Monitoring connection, for example Datadog, Sentry or PagerDuty.